**`OfBetaManagedAgentsAgentWithOverridess`, with two s's? Is that a typo in our repo or in Anthropic's Go SDK?**

It is the real field name in older v2 versions (Claude API version 2026-10-21). The latest Go SDK version removes the stray `s` from it and from three other beta union fields that have no constructor in v2:

| Older v2 | Latest |
| --- | --- |
| `OfBetaManagedAgentsAgentWithOverridess` | `OfBetaManagedAgentsAgentWithOverrides` |
| `OfBetaManagedAgentsMultiagentSelfs` | `OfBetaManagedAgentsMultiagentSelf` |
| `OfBetaManagedAgentsModelConfigsEffortBetaManagedAgentsEffortLevel` | `OfBetaManagedAgentsModelConfigEffortBetaManagedAgentsEffortLevel` |
| `OfContainers` | `OfContainer` |

The last rename covers beta unions only, and `MessageCreateParamsContainerUnion` keeps `OfContainers`. Two roster fields that do have constructors were also renamed, to `OfBetaManagedAgentsAgent` and `OfBetaManagedAgentsAdvisor`. When the compiler flags one of these names as `undefined` or an `unknown field`, switch to the other spelling.